**Assembling a starter async tool program from five pieces**

A team working in Rust, Ruby, PHP, Java, Go, C#, TypeScript or Python doesn't have to write a Claude async tool loop from nothing. Each of those eight languages has a program for the Messages API pattern in which a slow tool call gets a `running` result first and its outcome later. To build it, copy five consecutive parts into a single file without reordering them. The program belongs to the docs tutorial "Build an async tool loop".